**Decision Guide: Which Telemetry Destinations Call Fits the Task**

An organization that exports spans from the Claude API to OpenTelemetry destinations manages them with the beta Telemetry Destinations endpoints. Each task below maps to one call.

**To see which destinations exist,** use `GET /v1/organizations/telemetry_destinations`. The most recently created destinations come first.

**To find the destinations that cover particular workspaces,** use the same list call. It optionally returns only the destinations that cover given workspaces.

**To stop deliveries while keeping the destination,** update its state with `POST /v1/organizations/telemetry_destinations/{destination_id}`. The state, typed as `BetaTelemetryDestinationState`, is enabled or disabled and says whether the destination receives deliveries. A caller may set either value, so another update can enable the destination again.

**To change settings or workspace coverage,** use that update call as well. It handles a destination's settings, its state, and which workspaces it covers.

**To remove a destination,** send `DELETE /v1/organizations/telemetry_destinations/{destination_id}`. This deletes the destination's workspace list together with the destination, which makes it a different choice from disabling.

**To check a destination more than once,** call `POST /v1/organizations/telemetry_destinations/{destination_id}/test` with a wait of 10 seconds between tests of that destination. The API may answer an earlier request with status 429.

A destination found in the disabled state was not necessarily disabled by someone in the organization. In some cases the API disables an enabled destination on its own, and the `reason` of the disabled state says whether a caller or the API did it. Anthropic's OpenTelemetry export guide explains when the API disables a destination.